Update Workspace is the Claude API endpoint for changing an existing Workspace. It is called as `POST /v1/organizations/workspaces/{workspace_id}`, where `workspace_id` is a string path parameter that identifies the Workspace being changed. The request may also carry an `anthropic-version` header, which the endpoint treats as optional. A successful call returns a `Workspace` object.

```
POST /v1/organizations/workspaces/{workspace_id}
```